**Is `chatSessionRetentionDays` enough now that chats and tasks share a tab?**

*We already set that key in Claude Desktop on 3P to clear out idle conversations. Do I need to touch anything for Unified Claude?*

Set `taskSessionRetentionDays` as well. With Unified Claude, the single **Claude** tab for chats and tasks in Claude Desktop on third-party platforms (3P), messages sent from the home screen start tasks. `taskSessionRetentionDays` is the key for automatic deletion of idle sessions that covers every task, including new conversations that start as tasks.

The key's name depends on your setup. On a Claude apps gateway, and before Claude Desktop 19.28495.0, use its earlier name, `coworkSessionRetentionDays`.